**"Chat and Cowork unified" and app control in November 2026**

On November 20, 2026, a Team or Enterprise member who wanted Claude to operate desktop apps had to be in the new Claude experience, the one with "Chat and Cowork unified" turned on. Tasks begun from the separate "Cowork" option were excluded, and so was Claude Code, until Anthropic's December 10 update announced support there. These were the starting conditions of the computer use beta for those two plans.